**The separate rate limit of `claude-fable-5-2`**

The rate limit for Claude Fable 5.2 stands alone. Claude Fable 5.1 and Claude Fable 5 have one limit in common, and Claude Fable 5.2 is not part of it. The code edit in a Messages API migration is small, as in this Python example:

```python
model = "claude-fable-5-1"  # Before
model = "claude-fable-5-2"  # After
```

That edit also moves requests under a different limit, so look up your rate limits before production traffic goes to the new model name.